**Cutting the cost of returning to Claude's threads**

Every time you come back to review Claude's work in Slack, you have to reload the context. Five check-ins spread from morning to evening pay that price five times, so covering the same threads in a single sitting is cheaper. For people running multiple tasks with Claude Tag, this convention is known as batching your reviews.